**Q: I have an Admin API key for our organization. Can I use it to create a workload identity federation rule in the Claude API?**

No. The Claude API's Create Federation Rule endpoint, `POST /v1/organizations/federation_rules`, does not accept Admin API keys. It requires an OAuth access token that carries the `org:admin` scope. You can get such a token in two ways: from a workload identity federation rule, or by logging in with this command:

```bash
ant auth login --scope org:admin
```

Send the token as a bearer token in the `Authorization` header of the POST request. The call creates a federation rule owned by your organization, meaning an authorization rule that binds an external OIDC identity to Anthropic and mints access tokens for it.